**Q: One of our supplier contracts is coming up for renewal and I've got their new proposal sitting in my inbox. Can Anthropic's Operations plugin help me decide whether to renew?**

That job belongs to the `/vendor-review` command in the Operations plugin, from the anthropics/knowledge-work-plugins repository. The command evaluates a vendor through cost analysis, risk assessment, a contract summary and a renewal recommendation.

```
/vendor-review
```

After invoking it, provide the vendor name or the contract details, or upload a proposal such as the one you received. What comes back is a structured evaluation containing a cost analysis, risk flags and a recommendation. The command works standalone on the material you supply, and procurement and knowledge base connectors can enhance it.